Scene summaries, character breakdowns and lists of similar titles are among the things an entertainment team receives within seconds of uploading a screenplay, according to Anthropic's case study on Jumpcut. This package is called script coverage, and the goal of generating it automatically is to cut the hours spent analyzing each script so that teams can consider a more diverse array of projects. The tool that produces it is ScriptSense, which Jumpcut's founders built and chose to power with Claude.